Some fields have to be removed for one call, and one has to stay out afterward too. When asking the Claude API for a summary through on-demand compaction (beta `compact-2026-09-04`), strip `stop_sequences`, `output_config.format` and any `tool_choice` whose type is `any` or `tool`, because the API refuses a compaction request containing them. The longer-lasting restriction covers both that request and all requests holding the resulting `compaction` block, where a 400 follows from sending `output_config.task_budget.remaining`.